A test-prep company generates thousands of quiz questions overnight, and every request repeats the same long textbook chapter. The team has already moved the work to bulk asynchronous processing and assumes that this choice used up the available savings.

Two discounts can apply together on Claude Platform. The Message Batches API processes Messages requests asynchronously at 50 percent lower cost, and it also supports prompt caching, which lets requests reuse shared prompt content. The pricing discounts from prompt caching and Message Batches can stack, and caching can potentially cut processing time too.

To use both, the team marks the chapter's text block in each batch request's `system` list:

```json
{
  "type": "text",
  "text": "<the full chapter text>",
  "cache_control": {"type": "ephemeral"}
}
```

Cache hits in batches are best-effort, so the extra savings depend on how many requests hit the cache.